A `source_card` is the block that holds each reproduced social studies source in the `lesson.json` of Anthropic's `k12-lesson-plan-creation` skill (repository anthropics/k12-teacher-skills). Each source gets its own key, `shared.source_a` or `shared.source_b`, and the card carries title, author, date, origin and excerpt. A public-domain excerpt sized to the analysis is reproduced when the material is pre-1929 or government text. An image, political cartoon, photograph or copyrighted text cannot be reproduced, so it is named in the lesson plan with title, citation and where to find it, and is not represented on the student page.